A marketing team lead is writing a short internal guide for colleagues who will look for freelance video editors and copywriters through Claude. He wants the guide to list every tool that the freelancer plugin offers, with the names spelled exactly.

The listing for Fiverr's MCP in the Claude marketplace names seven tools:

```
find_freelancers
get_seller_profile
get_seller_reviews_summary
list_seller_gigs
list_seller_reviews
take_brief_to_mira
talk_to_mira
```

Two of the names, `take_brief_to_mira` and `talk_to_mira`, refer to Mira, Fiverr's AI headhunter, who matches users with suitable freelancers or teams for more complex or ambiguous projects. The lead can add two notes to his guide. Submitting a brief through Mira may require signing in to a Fiverr account. All payments and project checkout happen on fiverr.com, not inside Fiverr's MCP.